**Q: My understanding is that every close packet workbook from the small-business plugin includes a payroll tab. Is that correct?**

A: No, the Payroll sheet is conditional. The xlsx workbook that the month-end-prep skill in Anthropic's small-business plugin produces has three standard sheets: P&L, Reconciliation and Action Items. Payroll is a fourth sheet, and it is added only when a payroll connector is connected. A business with no payroll connector gets a three-sheet workbook, and a business with one connected gets four sheets. The same condition governs the one-page PDF summary in the close packet, where the Payroll line appears among the key figures only when a payroll connector is connected.